**Sending command output back from a home-built runner**

A developer at a solar-panel installer has written her own program to fetch jobs for a site-survey agent. It receives tool calls, but two questions remain: should it execute each one, and how does the output get back to the session?

Her program is a custom self-hosted worker for Claude Managed Agents (beta), meaning it calls the Environments Work endpoints directly instead of using the `ant` CLI or an SDK worker. Two duties apply here.

Before executing anything, it respects the session's permission policy. Only the tool calls that the policy allows get run.

After executing, it returns each result as an event, either `user.tool_result` or `user.custom_tool_result`.

The SDK workers already do both, so the `environments` worker source in the Python, TypeScript or Go SDK repository shows how. These duties come alongside others, including acknowledging work items, sending heartbeats and stopping the item at the end.